To translate a product manual, an agent on `claude-opus-5` keeps the original in one tab and the editor in another. Its driver holds a single "current page" variable that every action uses. Asked for the text of the original, it returns the editor's contents.

The bug breaks a rule of the SDK browser toolset (beta, Python and TypeScript). In a driver, the subclass of `BetaAbstractBrowserToolset20260801` that operates the browser, every member that takes a `tab_id` must act on the tab that the `tab_id` names. Falling back on whichever page was used last isn't enough.

The repair is to read `tab_id` from the member's typed input, look up the matching page, and run the action there. The same driver reports all open tabs, with exactly one active, from `_browser_state` (TypeScript: `browserState`).